Omar looks after Claude Tag for his company. The support team has rewritten the guidance that it wants Claude to follow, and Omar wants his Python script to apply the new text and then read it back to confirm that it matches the copy in version control.

The method that fits is Update Bundle, which sets the instructions of a Claude Tag Bundle. The Anthropic Python SDK added it in version 2.9.0, released on 2026-11-16. That release also began returning instructions on the Bundle object, which gives Omar the text to compare. His script needs 2.9.0 or later: it calls Update Bundle to set the instructions, then reads the instructions returned on the Bundle and checks them against the saved copy.